# Test plan for a Claude Managed Agents tool loop in TypeScript

Anthropic's reference custom tool loop (beta namespace, `@anthropic-ai/sdk` 1.19.0 or later) derives all its state from session events, so a port or modification can be tested by feeding it events and failures. In these cases `done` is the flag that marks a turn as over, and `seen` is the set of event IDs already handled.

**Permissions.** The state is `states.get(call.id) ?? call.evaluated_permission`.

1. A call of any kind in state `ask` must prompt for confirmation.
2. An `agent.custom_tool_use` in state `allow` must run, and an `agent.tool_use` in state `allow` must not.
3. A call in state `deny` or `closed` must cause no action.
4. A custom call with any other value must stay unrun, raise an error and exit the process.

**Queued confirmations.** Deliver a `user.tool_confirmation` without `processed_at`. The state must not change, since the server can still drop a queued confirmation, and its ID must stay out of `seen` until `processed_at` is set.

**Subagent threads.** Deliver only a thread status, which can be all the stream shows when the server closes a subagent's call. `session.thread_status_terminated` must remove calls with that `session_thread_id`. `session.thread_status_idle` must remove them unless `stop_reason.type` is `requires_action`.

**End of turn.** `session.status_idle` must set `done` and clear the calls only when `stop_reason.type !== "requires_action"`. A later `session.status_running`, `user.message` or `user.define_outcome` must reset `done` to false. `session.status_terminated` and `session.deleted` must clear the calls.

**Failed sends.** Make `sessions.events.send` fail. Expect a retry after 10 seconds for 408, 409, 429, 5xx and a missing status. Expect a rethrow for 401, 403, an aborted signal or a non-`Anthropic.APIError`. Expect the event to be dropped for any other status below 500.